For a pottery-studio booking bot on Claude Haiku 5.5, a developer wants log lines that hint at why replayed reasoning was discarded, and a teammate proposes alerting on a response header spotted once.

The header is `anthropic-thinking-prefix-mismatch`. It accompanies some Messages API responses that report a dropped `thinking` block, or a 400 when `thinking.block_binding.prefix_mismatch_behavior` is `"error"`. Two of its fields are hints: `pattern` names the shape of the history edit, in the words that the request-comparison script `prefix_diff.py` uses, and `changed_validated` gives the first changed path in the request.

Anthropic has not published this header, and it may change or stop without notice. Append it to the log line when it shows up, and never depend on it. Base the alert on the response body's `input_transformations` array, enabled by the beta header `thinking-binding-controls-2026-08-01`.